**A reviewer says my Claude Managed Agents request is broken because the per-tool overrides have `name` but no `type`. Are they right?**

They aren't. In the `configs` array of `agent_toolset_20260401`, `type` carries the same value as `name`, and you may leave it out of a request because the server infers it. These two entries therefore mean the same thing:

```json
{ "name": "grep", "enabled": false }
```

```json
{ "name": "grep", "type": "grep", "enabled": false }
```

Your reviewer may be going by API responses, where the rule differs: every `configs` entry that comes back includes `type`, whether or not you sent it. Code that reads responses can count on the field being there, while code that writes requests can skip it.